**Q: Which routes list keys, edit a key, and reactivate a disabled one in the Claude API's beta Organization API?**

Three endpoints under `/v1/organizations/api_keys` cover those tasks:

```
GET  /v1/organizations/api_keys
POST /v1/organizations/api_keys/{api_key_id}
POST /v1/organizations/api_keys/{api_key_id}/enable
```

The first is List API Keys, a `GET` on the collection. The second is Update API Key, a `POST` to the path of one key, where `{api_key_id}` stands for that key's ID. The third is Enable API Key, which turns a disabled API key back on; it is also a `POST`, with `/enable` added after the key's ID.